**Where are the official C# package and its code?**

*An old bookmark tells me `Anthropic` on NuGet is a community project. What do I install for the official client, and where can I read its code?*

Your bookmark is out of date. As of version 10+, the `Anthropic` package is the official Anthropic C# SDK, listed at https://www.nuget.org/packages/Anthropic. Its GitHub repository is https://github.com/anthropics/anthropic-sdk-csharp. Install it with:

```bash
dotnet add package Anthropic
```

Package versions 3.X and below belonged to the tryAGI community-built SDK, which has since moved to `tryAGI.Anthropic`. A project that needs to keep the former client should update its package reference to that name. The official library requires .NET Standard 2.0 or later.